**We route Claude Code through our own gateway with `ANTHROPIC_BASE_URL`. What context size do those sessions use, and what if the gateway can't handle that much?**

Since Claude Code 2.1.285, sessions behind a custom `ANTHROPIC_BASE_URL` use the 1M context window of models that have one. The release names those models as Opus 4.7+, Sonnet 5+ and Fable.

If your gateway stops at 200K, Anthropic's changelog for that version says to run this command:

```
/autocompact 200k
```

The step is only called for when the gateway has that 200K ceiling.